The marketing lead at a small hotel learns that a former contractor blocked every AI robot on the website. She now worries that travelers who ask Claude about room types or check-in times cannot get answers drawn from the hotel's own pages.

The robot to look at is Claude-User, the agent Anthropic may use to access websites when individuals ask Claude questions. It gives site owners control over which sites can be reached through such user-initiated requests. With Claude-User disabled, Anthropic's system cannot retrieve the site's content in response to a user's query, and the site may become less visible in user-directed web search.

To let those requests through, she checks robots.txt, the crawler-rules file in the site's top-level directory, and removes a rule like this one:

```
User-agent: Claude-User
Disallow: /
```